**Manatal in Claude: an introduction**

Manatal has a plugin in the Claude marketplace, at claude.com/marketplace/plugins/manatal. The listing introduces it with the tagline "Your AI recruiting assistant, inside Manatal" and opens its description with the sentence "Bring Manatal into Claude." Its purpose is to put Manatal's recruiting data within reach of a person who is working in Claude.

The listing describes three kinds of work. A user can search for candidates and add new ones. The same user can create jobs and review them. The third activity joins the first two: matching candidates to open roles. All three are done in plain language, so a user states a request in ordinary words.

Beneath that description, the listing names the plugin's tools, which are individual operations with identifiers such as `create_job`. Four of them concern jobs and matching:

- `create_job`
- `get_job`
- `get_match`
- `list_match_stages`

These names line up with the activities that the listing describes. The pair `create_job` and `get_job` corresponds to creating and reviewing jobs, while `get_match` and `list_match_stages` belong to the work of matching candidates to open roles. The listing gives each tool by name only, so the mapping rests on the names themselves and on the plugin's short description.